**Shell mode and interactive prompts in the Claude Code CLI**

Shell mode, the `!` prefix that runs a shell command directly in Claude Code, doesn't accept typed input while the command is running in the Claude Code CLI. That makes it the wrong place for commands that ask for a password or a confirmation. Left without your input, such a command might continue with an empty password or take its default answer, and that default can be yes. Run those commands in a separate terminal.